**To reject a tool call, can I just stay silent?**

*My Go code for Claude Managed Agents only sends a confirmation when the user says yes. On no, it hits `continue`. Seemed tidy.*

Move the send out of the yes branch. Every `ask` (an event whose `EvaluatedPermission` is `anthropic.BetaManagedAgentsAgentEvaluatedPermissionAsk`) gets an `OfUserToolConfirmation` event, and a refusal is stated as explicitly as an approval. Only `Result` changes:

```go
result := anthropic.BetaManagedAgentsUserToolConfirmationEventParamsResultDeny
if userSaidYes {
    result = anthropic.BetaManagedAgentsUserToolConfirmationEventParamsResultAllow
}
if _, err := client.Beta.Sessions.Events.Send(ctx, session.ID, anthropic.BetaSessionEventSendParams{
    Events: []anthropic.BetaManagedAgentsEventParamsUnion{{
        OfUserToolConfirmation: &anthropic.BetaManagedAgentsUserToolConfirmationEventParams{
            ToolUseID: current.ID,
            Result:    result,
        },
    }},
}); err != nil {
    panic(err)
}
```

Both outcomes go through the same beta call, `client.Beta.Sessions.Events.Send`, with `current.ID` from the paused event as `ToolUseID`. Afterwards, keep reading the stream.